For one oversized job, a moving company's quoting agent was given an added tool that looks up crane rentals. The run could price the crane but had no way to do its usual work.

The cause is how overrides behave in Claude Managed Agents (beta). When a session is created with an `agent_with_overrides` object, each supplied value replaces the agent's value in full; nothing is merged. A `tools` override naming only the new tool leaves the session without the agent's other tools. The list has to contain every tool the session should have.

In this Python example, `usual_tools` and `crane_tool` are the application's own tool definitions:

```python
session = client.beta.sessions.create(
    agent={
        "type": "agent_with_overrides",
        "id": agent.id,
        "tools": usual_tools + [crane_tool],
    },
    environment_id=environment.id,
)
```

The same full replacement applies to `model`, `system`, `mcp_servers` and `skills`.